**Am I right that central authorization for Claude's MCP connectors is an admin feature, and that Team accounts get it as well as Enterprise ones?**

You are right on both points. Anthropic's Claude changelog files the feature, called enterprise-managed authorization, under the department "IT and admins" and lists two account types for it: Team and Enterprise. Despite the word "enterprise" in its name, it is not limited to Enterprise accounts. Admins use it to provision MCP connectors, which link Claude to services such as Atlassian or Canva, through their identity provider, starting with Okta.